Everything on the Azure side is finished for a pet-adoption site's profile writer, yet nothing has told Anthropic to trust the tokens that Azure issues. The developer asks the person who manages the company's Anthropic organization what still has to be made, and who is able to make it.

Workload Identity Federation with Microsoft Entra ID needs three Anthropic resources before an Azure workload can reach the Claude API:

- a federation issuer, which registers the tenant's Entra issuer;
- a service account;
- a federation rule, which matches the claims in the Entra token.

Whoever does the work must have permission to create all three in the Claude Console for that Anthropic organization. On the Workload identity page (`platform.claude.com/keys/workload-identity`), clicking **Connect workload** and selecting the **Microsoft Entra** tile opens a wizard that creates them. Each Entra tenant that is federated needs its own issuer record.